A regional policy consultant has clients in Hong Kong, Seoul, Tokyo and Singapore, and she needs to know what public material she can query for each. Twinkle Hub, listed in the Claude marketplace, holds different things in each place. For Hong Kong it covers Legislative Council Hansard (the record of debates) and bills, Monetary Authority data, and spatial layers. For South Korea it covers statutes and court precedents. For Japan and Singapore it covers the national open data catalogues. So a question about a Hong Kong debate or a South Korean precedent matches what Twinkle Hub lists, while her work on Japan and Singapore would go through those two countries' national catalogues.